**Q: Getting "Invalid signature" from the Zoom Meeting SDK. Likely causes?**

The Zoom plugin's Meeting SDK Signature Playbook, from the partner-built Claude plugin in anthropics/knowledge-work-plugins, lists four common ones:

1. The wrong secret was used.
2. The `mn` (meeting number) field has the wrong format; the meeting number must be digits only.
3. The `exp` or `tokenExp` value has expired.
4. The signature was generated for role=1 but the client is joining, or vice versa.

For the fourth, `role` is `1` to start as host and `0` to join as attendee, and the value has to match the action. For the third, check the server's clock too, since the playbook warns that server time matters.